**`CLAUDE_CODE_RESUME_HINT_COMMAND`**

`CLAUDE_CODE_RESUME_HINT_COMMAND` was added in Claude Code 2.1.323. It is meant for a program that starts Claude Code, Anthropic's agentic coding tool. Such a program can set the variable so that Claude Code's exit hint names the program's own resume command. The variable concerns which command the exit hint names.